**Pre-warming the Claude prompt cache is free because nothing gets generated, isn't it? And how would I know it worked?**

Only the output side is free. A pre-warm request (`max_tokens: 0` on the Claude API) bills zero output tokens, but it incurs a cache write charge if the prefix is not already cached, the same as any other request.

To confirm that a write occurred, check `usage.cache_creation_input_tokens` in the response. These fields from a `usage` block show a write of 5,120 tokens with no output:

```json
"input_tokens": 8,
"cache_creation_input_tokens": 5120,
"cache_read_input_tokens": 0,
"output_tokens": 0
```